# Annotated request: seven cost dimensions, one row per day

The Usage and Cost Analytics API (beta) can split a Claude Console organization's daily cost seven ways in a single call. This Python SDK request covers the first week of September 2026:

```python
client = anthropic.Anthropic()

rows = client.beta.organization.analytics.cost.list(
    starting_at="2026-09-01T00:00:00Z",
    ending_at="2026-09-08T00:00:00Z",
    time_bucket_width="1d",
    group_by=[
        "workspace_id",
        "model",
        "service_tier",
        "context_window",
        "inference_geo",
        "cost_type",
        "token_type",
    ],
    limit=1000,
)

for row in rows:
    print(row.starting_at, row.group.workspace_id, row.group.model, row.cost.amount)
```

**`time_bucket_width="1d"`** makes the rows daily. The parameter is optional. Developers who know the legacy Claude Enterprise reports will recognize its values from `bucket_width`, which defaulted to `1d` on `usage_report` and `cost_report`.

**`ending_at`** can't be dropped here, because setting `time_bucket_width` makes it mandatory. Switching to `1m` buckets would also cap the request at 24 hours, so this seven-day range would be too long. The legacy `usage_report` and `cost_report` were looser on both points: `ending_at` was optional, and `1m` buckets could run to 31 days.

**`group_by`** decides which dimensions the rows are split by. The loop reads the day from `row.starting_at`, the dimensions from `row.group` and the cost from `row.cost.amount`.

**`workspace_id`** identifies the default workspace the same way as any other, with a real `wrkspc_` ID that also works in the `workspace_ids[]` filter. That ID may be absent from a workspace list you fetched earlier, since List Workspaces skips the default workspace unless the call includes `include_default=true`. Get Workspace settles the matter for any ID you don't recognize: the default workspace comes back with `"name": "Default"`.